**Gmail connector: default behavior and approval settings**

The Gmail connector, once connected, lets Claude search and read your email without asking by default. Changes are governed by settings that you should check before asking for one, if you want to approve each yourself. Changes include sending a message, moving it to Trash, and marking it as spam. The three settings are **Permission mode** in the message box, the connector's **Tool permissions**, and the approval mode of each scheduled task.